Dispatchers at a ski resort consult their lift-operations assistant only now and then, often with long quiet stretches in between. To keep the operations handbook warm, the Rust developer considered a timer that sends dummy questions.

Prompt caching on the Claude API has a setting for this: the TTL, or time to live, of cached content, which can be one hour. In the Rust SDK (the beta `anthropic` crate), the developer swaps `CacheControl::ephemeral()` for a `CacheControlEphemeral` value with the TTL set:

```rust
let system = TextBlockParam::new(handbook)
    .cache_control(CacheControlEphemeral::new().ttl(CacheControlEphemeralTtl::OneHour));
let message = client.messages().create(params.system([system])).await?;
```

Only the argument to `cache_control` changes; the handbook is still a `TextBlockParam` passed in the system array of a `MessageCreateParams`. To confirm that a later question read the handbook from the cache, the developer prints `message.usage.cache_read_input_tokens`.